In December, the owner of a small US catering business asks for a "year-end summary." Aisha wants to know what she owes, and she also has several hired bartenders and drivers to account for.

The tax-season-organizer skill in Anthropic's Small Business plugin treats this as a combined request, since some users who ask for a year-end summary need both of its modes. It also fixes the order. Claude is told to run 1099 prep first, which compiles the contractors paid USD 600 or more and flags records missing a W-9 form or tax ID. The skill's stated reason is that this mode drives the most action items. The quarterly estimated tax calculation runs last. For Aisha, the contractor list and its follow-ups come ahead of her payment estimate, and both are prep material for her accountant.